The sample gentle reminder email in the invoice-chase skill of Anthropic's Small Business plugin carries the subject line "Quick reminder: Invoice #1042 for USD 1,200", which puts the invoice number and amount up front. Its body repeats the number and amount, gives the due date of April 9, and says the payment has not come through yet. A link to pay online follows. The email ends with thanks, an invitation to mention anything that looks off on the invoice, and the owner's name.